**Q: At what moments does Managed Agents actually verify that an MCP server's host is on my allowlist?**

There are two, provided the cloud environment uses `limited` networking and `allow_mcp_servers` is off, which is the default. Claude Managed Agents (beta) first checks at session creation: if an MCP server's host is missing from `allowed_hosts`, the request is rejected. The same check runs again whenever a session update changes `mcp_servers` (Java, PHP: `mcpServers`; C#: `McpServers`; Go: `MCPServers`).

To pass it, list the server's host in `allowed_hosts`, and only for servers you operate or trust. Each listed host becomes reachable by code in the sandbox as well.